**Q: The `/usage` report in my TypeScript Agent SDK app has a dollar total for the session. That's what my plan charges me, right?**

A: No. Claude Code computes `session.total_cost_usd` in `SDKUsageReport` locally from token counts, so it is an estimate and not what your plan bills. The usage-credits spend that the server reports is a separate block, `rate_limits.extra_usage`.

The `session` object holds Claude Code's running cost and usage totals: `total_cost_usd`, `total_api_duration_ms`, `total_duration_ms`, `total_lines_added`, `total_lines_removed`, and `model_usage`, which maps each model name to a `ModelUsage` entry. These values are read from the same ledger as `total_cost_usd` and `modelUsage` on `SDKResultMessage`. `SDKUsageReport`, the structured `/usage` result, is experimental and exported from Agent SDK v0.3.273 onward.